SLayer is Motley's open-source semantic engine, and Motley is built on it. Motley, in turn, is available to Claude through the Motley AI plugin in the Claude marketplace, which provides a governed semantic layer over a connected business database. That layer consists of shared metric definitions, dimensions and table relationships.